**Q: How do I actually code it so older copies of an MCP app widget switch themselves off?**

Earlier widget iframes stay mounted in the chat, so the `build-mcp-app` skill in the `mcp-server-dev` plugin gives this supersession pattern:

```js
let superseded = false;
const seq = Date.now() + Math.random();
const bc = new BroadcastChannel("my-widget");
bc.onmessage = (e) => {
  if (e.data?.seq > seq) {
    superseded = true;
    document.body.classList.add("superseded"); // opacity:.45; pointer-events:none
  }
};
bc.postMessage({ seq });

// Guard outbound calls:
function safeSend(msg) {
  if (!superseded) app.sendMessage(msg);
}
```

Every instance computes a `seq` number and posts it on the shared channel. An instance that receives a higher `seq` marks itself superseded and adds a `superseded` class to its body, styled with opacity .45 and pointer-events none. The `safeSend` wrapper calls `app.sendMessage` only if the instance has not been superseded.